Three questions to ask an attorney before accepting a refusal form the last item of a one-page summary prepared for non-lawyers whose AI use case is headed for a NOT APPROVED classification without attorney review. The summary also describes the use case and scope, names the blocking red line or registry entry, anticipates what the business will probably request from the attorney, and sketches any narrower version that might clear the elevated tier. Claude is directed to produce it by the ai-governance-legal plugin's use-case-triage skill, in the repository anthropics/claude-for-legal.